**Workload authorization grants in self-hosted Claude Managed Agents**

Workload authorization grants came to self-hosted Claude Managed Agents in beta on December 9, 2026, as part of agent identity. With them, your server can get an OAuth access token for each agent. That token takes the place of one that you would supply. Agents can then call MCP servers that an authorization server protects.